`marketplace-apps.md` is a reference file in the `rest-api` skill of the Zoom plugin, a Claude plugin kept in the `partner-built` folder of Anthropic's knowledge-work-plugins GitHub repository. It is an endpoint inventory for the Zoom Marketplace API, meaning a list of that API's HTTP methods and paths. The file mirrors the official Zoom API Hub OpenAPI document for this product area, and it records two addresses:

```
OpenAPI JSON: https://developers.zoom.us/api-hub/marketplace/methods/endpoints.json
Base URL:     https://api.zoom.us/v2
```